# How to get a recipe card from Claude and cook from it

Claude can present a recipe as a formatted card that is easier to follow than a block of text. The card is interactive and includes a guided cooking mode.

**Before starting**

Use Claude on web or desktop, with web search enabled and an active internet connection. On Claude for iOS and Android, recipes are delivered as text in the conversation and no card appears.

**Steps**

1. **Ask naturally.** No special command is needed. Claude decides from the question whether a visual response suits it.
2. **Answer any follow-up question.** If Claude needs more information first, it may show interactive inputs at the bottom of the chat. These are clickable or tappable options such as multiple choice questions, multi-select lists or a ranking interface. They do not appear for every request, because availability may vary with the type of question and the information available. Using them is optional, and a typed reply in the chat is always accepted.
3. **Rephrase if the reply is plain text.** Ask for the recipe directly. For example, replace "Do you know any chocolate chip cookie recipes?" with "Show me a recipe for chocolate chip cookies."
4. **Adjust the card.** Change the number of servings to match how many people are eating, or switch the units of measurement.
5. **Start cooking.** Click "Get cooking" to launch a step-by-step interface that walks through the recipe.